A cost accountant notices that the priced downtime total is lower than he expected. A diagnosed lathe failure is missing from it, and he asks whether it could be counted with a note saying that its safety status is unclear.

Under the `daily-production-report` skill in Anthropic's Claude for Manufacturing plugin, it cannot. A breakdown diagnosis record with no `safety_flagged` value is blocked. It appears only in a separate "Blocked — safety status unknown" list, placed first, above both downtime rankings. The entry gives the asset, the start time and the reason: *safety status missing on a diagnosis record — not ranked until confirmed.*

Until the flag is known, the record stays out of the minutes ranking, the frequency ranking and every total, and it is not priced. The skill states that labelling it "unknown" and ranking it anyway is not blocking it.